**Q: `effortLevel` in settings, the `--effort` flag, an env var: which wins?**

The environment variable does. Claude Code ranks these three as follows: `CLAUDE_CODE_EFFORT_LEVEL` takes precedence over both of the others, the `--effort` flag comes next and overrides the setting for one session, and the `effortLevel` key in a settings file comes last. So if your project settings say `"effortLevel": "medium"` and you start Claude Code with `--effort`, that session uses the flag's level. If `CLAUDE_CODE_EFFORT_LEVEL` is also set, its value beats the flag, so check for it when `--effort` appears to do nothing.